**The React Aria plugin in the Claude marketplace has just one tool, for fetching a docs page, correct?**

No, it has three. The React Aria plugin's listing in the Claude marketplace on claude.com names these tools:

- `list_react_aria_pages`
- `get_react_aria_page_info`
- `get_react_aria_page`

The listing describes what the plugin provides as tools for browsing the React Aria documentation, using the content available at https://react-aria.adobe.com. Two of the names are easy to confuse: `get_react_aria_page_info` and `get_react_aria_page` are separate tools, and their names differ only by the `_info` suffix. The remaining tool, `list_react_aria_pages`, is the only one whose name begins with `list_` and ends in the plural `pages`.